**Q: Valid values for `allowed_callers` on Claude tools?**

There are four. In the Claude Messages API, `allowed_callers` is an optional array that appears on the custom `Tool` object and on `WebFetchTool20250910`, the web fetch tool whose type is `web_fetch_20250910`. Each element of the array is one of these strings:

- `"direct"`
- `"code_execution_20250825"`
- `"code_execution_20260120"`
- `"code_execution_20260521"`

Three of the values name versions of the code execution tool, and the remaining one is `"direct"`. Because the field is optional, a tool definition can leave it out. A web fetch entry listing two callers looks like this:

```json
{
  "type": "web_fetch_20250910",
  "name": "web_fetch",
  "allowed_callers": ["direct", "code_execution_20260120"]
}
```